**Building fake failures for a test suite**

A pottery studio's class-booking bot relies on server-held conversations, and its developer wants a mock server that imitates each coded failure without calling Claude.

The bot uses message threads, a Messages API beta (`message-threads-2026-08-12` header). The mocks need five `error_code` values, placed in `error.details`:

| `error_code` | Status | `error.type` |
| --- | --- | --- |
| `thread_not_found` | 404 | `not_found_error` |
| `thread_fingerprint_mismatch` | 400 | `invalid_request_error` |
| `thread_already_continued` | 400 | `invalid_request_error` |
| `thread_continue_in_flight` | 400 | `invalid_request_error` |
| `thread_unsupported_request` | 400 | `invalid_request_error` |

A faithful mock also copies the side effects, which are none. The Claude API returns all five before the model runs, so the request consumes no tokens and leaves the thread and its expiry time as they were. Add one more fixture for a 400 that has no `error_code`, since some requests with `thread` return that.